A maintainer has a long list of files that still call the old logger, and she has been pasting their names into Claude Code one at a time. A bash loop can start one run per file instead:

```bash
for file in $(cat files.txt); do
  claude --bare -p "Migrate $file to the new logger API and commit. Reply OK or FAIL." \
    --allowedTools "Read,Edit,Bash(git add *),Bash(git commit *)" \
    --permission-mode dontAsk \
    --max-turns 20
done
```

When a run finishes, Claude replies `OK` or `FAIL`. A run that hits the turn limit exits with an error instead. Because `--bare` doesn't use the claude.ai login, she needs `ANTHROPIC_API_KEY`, an `apiKeyHelper` in a `--settings` file, or cloud provider credentials. She should try three files first, see what goes wrong, fix the prompt, and then run the rest.